To predict the time-based part of its bill, a vineyard's harvest-planning app multiplies working minutes by the number of parallel helpers. With three helpers busy for the same half hour it predicts ninety minutes, which is far above what the platform reports.

Claude Managed Agents (beta) prices a session's running time on `usage.active_seconds`, a field of the session's `usage` object (`usage.activeSeconds` in Java and PHP, `Usage.ActiveSeconds` in C# and Go). At the session level, overlapping activity from concurrent threads counts once, so three threads active over the same half hour add thirty minutes. Running time is listed at $0.08 USD per hour and forms one part of the session's list cost, next to model tokens and web searches. The app can drop its multiplication and read the session-level field, since that is the time the runtime cost is priced on.